**Stopping a device from moving to an admin console configuration**

To make Claude Desktop ignore the Enterprise Admin Console and stay on the device's managed profile, first check what the profile does. A profile that leaves the device on standard Claude Desktop takes the value `1p`, while one that says what the app connects to takes `3p`. The value goes in the `deploymentMode` key. Any device already on the console's configuration drops it the next time the app launches. If a device runs a version earlier than 4.16336.0, add `disableDeploymentModeChooser` too.